Searching the client for a method called `withRawResponse()` cost the developer of a ski-rental chatbot a few minutes and turned up nothing. The aim was simple: look at the HTTP response of a Claude call, headers included, instead of just the finished message.

The Claude API PHP SDK has no such method. The HTTP response comes from calling through `->raw`, placed between the resource and the method, with one array of camelCase keys as the argument:

```php
$response = $client->messages->raw->create([
    'model' => 'claude-opus-5-6',
    'maxTokens' => 1024,
    'messages' => [['role' => 'user', 'content' => 'Which ski length suits a beginner?']],
]);
```

Beta calls follow the same pattern through `$client->beta->messages->raw`, and there `'betas'` is one more key in the array. In both cases `$response->parse()` returns the normal result when the chatbot needs it.